**Q: A colleague told me the Zyte Web Data plugin for Claude Code can push a finished scraper somewhere so that it runs on a schedule. Is that true?**

Your colleague is right. Zyte Web Data has a command named `/scrape-deploy`, which deploys finished spiders to Scrapy Cloud for scheduled, monitored crawls. A spider is the Scrapy program that crawls a website, and the plugin's `/scrape` command assembles one in the last of its five stages. The marketplace listing presents deployment as something you can also do with a finished spider. It describes the generated code as a standard Scrapy project that you can run independently as well.